**Q: Do my developers need to learn a different API if we move from hosted to self-hosted Managed Agents?**

Not for the core APIs. Anthropic says that developers using self-hosted Claude Managed Agents still build agents with the same core APIs as the hosted Managed Agents service. What changes is who runs the infrastructure. In the hosted service on the Claude Platform, Anthropic runs it. In the self-hosted option, which entered private beta on November 12, 2026, your organization operates the Managed Agents server, its database, and the workers in your own cloud or on-premise. Anthropic's statement covers the core APIs specifically.